An engineering manager is deciding whether her team should spend 45 minutes on an exercise about breaking up an overgrown agent, and she asks what improvement it actually showed. Anthropic's StockPilot workshop from Code with Claude 2026 reports a measured answer.

According to the workshop, decomposing its inventory agent with Skills, code execution and Claude Managed Agents raised the eval score from 71% before to 92% after, on a suite of 12 tasks. Those figures come with a caveat from the workshop itself: LLM variance is ±8 points per run, so a participant's own results can land above or below them. The reference ranges are kept in `evals/reference_scores.json`, where her team can compare their numbers with the expected spread.